# How to Create, Fill and Start Breakout Rooms as a Host (Zoom Windows Meeting SDK, C++)

These steps follow the breakout room workflow in the partner-built Zoom plugin (GitHub repository anthropics/knowledge-work-plugins). A host typically holds three roles: Creator (`IBOCreator`, which creates rooms, configures settings and preassigns users), Data (`IBOData`, which reads room and user information) and Admin (`IBOAdmin`, which manages running rooms).

**Configure, then create.** When the Creator role is received, set the options first with `ConfigureBreakoutRooms(creator)`. Then call `creator->CreateBO()` once per room, passing the room name as a wide string.

```cpp
void OnCreatorRoleReceived(IBOCreator* creator, IBOData* data) {
    // Step 1: Configure options
    ConfigureBreakoutRooms(creator);
    
    // Step 2: Create rooms
    creator->CreateBO(L"Team Alpha");
    creator->CreateBO(L"Team Beta");
    
    // Step 3: Wait for onCreateBOResponse callback...
}
```

**Wait for the response.** The handler stops after the `CreateBO` calls. The workflow does not assign anyone or start anything until the `onCreateBOResponse` callback has come back, and it places that later work in a different handler, `OnRoomsCreated`.

**Assign, then start.** Inside `OnRoomsCreated`, place each user with the helper `PreassignUser(creator, data, userName, roomName)`, which needs both the Creator and Data interfaces. When the assignments are made, pass the Admin interface to `StartBreakoutRooms(admin)`.

```cpp
void OnRoomsCreated(IBOCreator* creator, IBOData* data, IBOAdmin* admin) {
    // Step 4: Assign users
    PreassignUser(creator, data, L"John", L"Team Alpha");
    PreassignUser(creator, data, L"Jane", L"Team Beta");
    
    // Step 5: Start rooms
    StartBreakoutRooms(admin);
}
```

The SDK's error codes include `BOControllerError_NO_ONE_HAS_BEEN_ASSIGNED` (code 6), which means the rooms cannot start because no users are assigned.